**Two of us are arguing. He says Claude Viewer sees only the vault, never what's inside; I say it sees everything, secrets included. Who wins? (Claude Models on Google Cloud, Anthropic managed.)**

Neither of you. On Claude Models on Google Cloud (Anthropic managed), `roles/claude.viewer` holds the IAM permission `vaults.get`, which covers the vault and two credential routes:

```
GET /v1/vaults/{vault_id}
GET /v1/vaults/{vault_id}/credentials
GET /v1/vaults/{vault_id}/credentials/{credential_id}
```

So he's wrong about the contents: a Viewer can list the credentials in a vault and read each one. You're wrong about the secrets, because the service never returns a credential's secret fields. A Viewer learns which credentials a vault holds without receiving the secret values.